Two bills for one set of requests, one with every input token at the plain input price and one with each session's caching priced alone, differed by a ratio of 1.7. Output tokens stayed the same in both, and the 87 requests with prompts above 100,000 tokens were charged the higher long context prices on each side. Anthropic built these bills from token counts recorded in Claude Haiku 5.5's run of October 7, 2026. Re-pricing was the method because Claude Managed Agents, where the run took place, handles prompt caching on its own.